**How to Make Write Tools Available in Claude's Microsoft 365 Connector**

This guide is for organizations on Claude Team or Enterprise accounts, the two account types the feature is for. Write tools are the part of Claude's Microsoft 365 connector that lets Claude take actions in Microsoft 365 instead of only reading and searching. Members cannot use them until two separate approvals have been given.

**Approval A: consent in Microsoft Entra.** Write tools come with an updated permission set. A Microsoft Entra administrator has to consent to that updated set.

**Approval B: enablement for the organization.** An admin has to turn the write tools on for the organization.

Neither approval is enough alone. If the Microsoft Entra administrator has consented but no admin has turned the tools on, members still cannot use them. The reverse case has the same result: turning the tools on does not remove the need for the Entra administrator's consent.

**What to look for in the settings.** The Microsoft 365 connector's settings list a group labeled "Write/delete tools". One of the tools in that group is:

```
outlook_send_mail
```

**Checklist before telling members the feature is ready**

- The organization has a Team or Enterprise account.
- A Microsoft Entra administrator has consented to the updated permission set.
- An admin has turned write tools on for the organization.

When both approvals are in place, members can use the write tools, and the connector can write for them as well as read and search.